**Cross-session `SendMessage` and `ListAgents` in Claude Code**

`SendMessage` became a cross-session tool in Claude Code 2.1.224, dated August 7, 2026. From that version, one Claude Code session could send a message to another, and the two sessions could be on any of your machines. Its companion, `ListAgents`, discovers the sessions that can be messaged. The release listed macOS and Linux as the platforms for this cross-session messaging.